**Q: First time using Voyage AI. What do I need to set up before I can generate an embedding?**

The embeddings guide in Anthropic's Claude Cookbooks lists three steps. Sign up on Voyage AI's website at dash.voyageai.com, obtain an API key, and then, for convenience, store the key in an environment variable:

```bash
export VOYAGE_API_KEY="<your secret key>"
```

With the key in place, there are two routes to the embeddings themselves, which are vectors of floating point numbers representing your text. You can use the official `voyageai` Python package, or you can send HTTP requests to Voyage's API.